A count of remote sessions that goes up to 5,000 appears in the Claude Compliance API's project details under the name `chats_count`. Despite that name, the field counts whichever conversations the project contains: chats in one kind of project, remote sessions in the other. The flag that tells the two kinds apart is `is_coordinated`, set to true for a project of remote sessions and to false for a project of chats.